# Troubleshooting checklist: a Create Action URL request that doesn't return a link

When a call to Create Action URL, in the Claude API's beta user profiles API, does not give you a link, compare each part of the request with the endpoint's definition.

**Method and path.** Confirm that you are sending a POST, and that the path is `/v1/user_profiles/{user_profile_id}/action_urls`. The final segment is plural and written with an underscore.

**The ID in the path.** `user_profile_id` is a string, and it must identify the user profile that the action is for. Profile IDs have the form `uprof_...`, so a value with another prefix, or an unset shell variable that leaves the segment empty, deserves a second look.

**The body.** There is one body parameter, `action`, of type `BetaUserProfileAction`. It states which action is taken by the person who opens the URL. It is an object, so `type` sits inside `action` and not at the top level:

```json
{"action": {"type": "enroll_end_user"}}
```

**The credential.** Match the bearer token to the platform you are calling:

| Platform | Header |
|---|---|
| Claude API at `api.anthropic.com` | `Authorization: Bearer $ANTHROPIC_API_KEY` |
| Google Cloud (Anthropic managed) | `Authorization: Bearer $(gcloud auth application-default print-access-token)` |

**The Anthropic headers.** Three are defined for this endpoint, and each is optional. `anthropic-version` takes a string, `anthropic-workspace-id` takes a string, and `anthropic-beta` takes an array of AnthropicBeta values. If you do send one, check its spelling and its type.